**Opus-only?**

*Citations: just the Opus line, or do Haiku, Sonnet and the 4.x models get them too?*

All of them do. Citations, meaning Claude's ability to return the exact passages from your documents that back each claim, are available on every model, and the Messages API offers the feature for all models with none excluded. That includes `claude-haiku-5-5`, `claude-haiku-4-5-20251001`, `claude-sonnet-5-6` and `claude-sonnet-4-6`, as well as `claude-opus-5-6`, `claude-opus-4-5-20251101`, `claude-fable-5-2` and `claude-mythos-5-2`. Pick the model for your own reasons, then set `"citations": {"enabled": True}` on the `document` block in your Messages API request. The limit to keep in mind concerns the API and has nothing to do with the model: Managed Agents does not offer citations.